Anthropic's Code Modernization Playbook treats cloud-based and local deployment options as part of flexible deployment for agentic coding solutions. Its claim is that having both options ensures all organizations can benefit from AI assistance, regardless of their security posture or infrastructure constraints. Flexible deployment is among the capabilities the playbook says to evaluate when choosing a tool for code modernization.